**Self-test: proving that a preserved-thinking fix worked**

Background: on Claude API models with preserved thinking (for example Opus 5.5+ and Sonnet 5.5+), editing already-sent `system`, `tools` or messages invalidates later `thinking` blocks. A conversation where that happens has a *break*, and *break share* is the fraction of replayed conversations with one.

**1. You changed one cause of breaks. What evidence marks it "applied and measured"?**
Break share and first-break turn, each taken before and after that single change. Add the eval score where an eval exists.

**2. The fix alters what the model does, and the team has no eval. What is its status?**
It is tagged "needs an eval". Safety fixes are the exception to that rule.

**3. What is the smallest eval that will do?**
Freeze 20-30 real conversations from the capture. Judge each conversation by whichever method is cheapest for the workload: a diff against golden outputs, a short rubric, or an automated checker. Write a runner that replays one configuration and prints pass rate beside break share. The three arms are approved as one budget.

**4. When does the production value of `prefix_mismatch_behavior` change?**
Last, in a diff that contains nothing else, with explicit approval. The replayed slice must first show zero new drops for every cause that was fixed.

**5. Six weeks later someone adds a timestamp to the system prompt. What catches it before release?**
A CI job that replays one multi-turn capture per traffic class with `prefix_mismatch_behavior` set to `"error"`. The re-rendered prompt is a new prefix edit, so the replay fails and the build fails with it.